**I opened my plugin's `.local.md` in vim, changed a value, saved, and nothing happened in my running session. Am I not supposed to edit it by hand?**

Editing by hand is fine; what's missing is a restart. The examples in plugin-dev's plugin-settings skill say users can edit a `.claude/<plugin-name>.local.md` settings file manually, but changes take effect only after Claude Code is exited and started again, because hooks can't be hot-swapped. The sequence shown is:

```bash
# Edit settings
vim .claude/my-plugin.local.md

# Changes take effect after restart
exit  # Exit Claude Code
claude  # Restart
```

Save the file, run `exit` to leave Claude Code, then run `claude` to relaunch it, and the edited settings apply.